Getting more than 128K output tokens from Claude Haiku 5.5 takes two things: the Message Batches API in place of the synchronous Messages API, and a beta header. With both, the model can generate up to 300K tokens. The header's value is `output-300k-2026-03-24`. It gives the same 300K batch limit to Claude Opus 4.6, Opus 4.7, Opus 4.8, Opus 5, and Opus 5.5, and to Claude Sonnet 4.6, Sonnet 5, and Sonnet 5.5.